As a required request header on the Claude API, `anthropic-version` selects the API version for a call. Its value is a date string, such as the latest version shown here:

```
anthropic-version: 2026-10-21
```

A request sent as raw HTTP must include this line itself. Anthropic's client SDK fills in the header automatically, so an application that makes its calls through the SDK does not have to add it by hand.